**Q: Since chat history for the Excel add-in is saved in my browser, my spreadsheet contents never leave my machine, correct?**

That's a misreading. Local storage describes where Claude for Excel keeps your chat history, not where conversations are sent. When you sign in with a Claude account and connect directly to Anthropic, the add-in sends your conversations to Anthropic. That includes the content Claude reads from your workbook and any files you attach.

Clearing chat history in Settings removes only the browser copy, not the messages or attached files Anthropic keeps. On the backend, inputs and outputs are deleted within 30 days of receipt or generation, apart from the cases outlined in the privacy article "How long do you store my organization's data?"